# Flashcards: the content limit on Claude OpenTelemetry spans

These cards cover tracing for the Claude API and the Anthropic SDK in Full content mode, where spans (the steps of a trace) include model prompts and responses.

**How much content fits on one span by default?**
Up to 0.75 MB.

**Why that size?**
It holds a 200k-token context window of English text and remains below 1 MB, the request limit of many observability platforms and proxies.

**What marks a span that went over?**
The attribute `anthropic.content.truncated` equals `true`. The SDK or the API did the shortening.

**What does a request span lose first?**
The system prompt and the oldest messages.

**And a tool span?**
Blocks at the end of the tool result.

**When does the limit go up?**
When the observability platform takes bigger payloads. Raise or remove the limit to keep long prompts and responses intact. About 4 MB covers a full 1M-token context window.

**When does it go down?**
When the platform, or a proxy ahead of it, turns away large requests.

**What is the SDK setting called?**
It is `traces.max_content_bytes`, spelled `traces.maxContentBytes` in TypeScript, Java and PHP and `Traces.MaxContentBytes` in C#. Go uses `option.WithOpenTelemetryTracesMaxContentBytes()`.

**Where is it in the Claude Console?**
While adding a destination, set **Span content** to **Full content**. Then find **Maximum content size in MB** in the **Traces** section, under **Advanced**.

**When does the Console pick a limit for you?**
When the destination's **Provider** is a partner platform. The Console then uses a value that the platform accepts.